With programmatic tool calling, where code in the Claude API's `code_execution` tool calls client tools, the follow-up request has one extra requirement. The user message of `tool_result` blocks is the same one used for a deferred server tool, but the request also passes back the `id` from the response's `container` field. The result block for `code_execution` arrives only when the code completes, which can take more than one round of tool results.